**Q: I'm on Windows and copied my project folder path straight out of the address bar. Can I paste it as is into the Claude for Desktop config for my C# MCP server?**

Edit it first, so that every backslash in the path is doubled. On Windows, the entry for the C# weather server from the Model Context Protocol (MCP) tutorial looks like this in `claude_desktop_config.json`:

```json
{
  "mcpServers": {
    "weather": {
      "command": "dotnet",
      "args": [
        "run",
        "--project",
        "C:\\ABSOLUTE\\PATH\\TO\\PROJECT",
        "--no-build"
      ]
    }
  }
}
```

Replace the placeholder with the absolute path of your project, keeping the `\\` form between folders. The command and remaining arguments match the macOS and Linux version. In PowerShell notation the file lives at `$env:AppData\Claude\claude_desktop_config.json`.